**`StartRecording(time, path)` as a fallback**

`StartRecording(time, path)` starts local recording, and the Zoom plugin's Meeting SDK Linux guide uses it as the fallback in its runtime capability detection example. The bot first asks the recording controller `CanStartRawRecording()`. When the result is anything other than `SDKERR_SUCCESS`, it checks `CanStartRecording(true)`, and it makes the local recording call only if that second check returns `SDKERR_SUCCESS`.

```cpp
SDKError canRecord = record_ctrl->CanStartRawRecording();
if (canRecord != SDKERR_SUCCESS) {
    // Fallback: Try local recording
    if (record_ctrl->CanStartRecording(true) == SDKERR_SUCCESS) {
        record_ctrl->StartRecording(time, path);
    }
}
```